**`CLAUDE_CODE_SUBPROCESS_ENV_SCRUB` and file limits on Linux**

`CLAUDE_CODE_SUBPROCESS_ENV_SCRUB` was changed on Linux in Claude Code 2.1.359, released January 5, 2027, to apply the file limits of `sandbox.enabled`. Those limits reached even the commands listed in `excludedCommands`. To allow a path, add it to `sandbox.filesystem.allowRead` or `sandbox.filesystem.allowWrite`, and put those entries in user settings.